HIPAA readiness, when turned on for an organization, makes that organization unable to get Enterprise Frontier Safeguards (EFS), which is in beta on Claude Platform on AWS. The exclusion runs the other way too, since EFS access depends on Anthropic's record that the organization doesn't process protected health information (PHI), and that record rules out HIPAA readiness. A Business Associate Agreement (BAA) is a different matter: on Claude Platform on AWS, a BAA alone doesn't keep you from using EFS.